**Writing generic error handling for message threads. What's a sensible branch for the "unsupported request" 400, given that I can't predict every cause?**

On a Messages API request that uses `thread` (beta, header `message-threads-2026-08-12`), a 400 with `error_code` `thread_unsupported_request` means the request asks for something threads can't do. One known trigger is a fifth `cache_control` breakpoint, since a threaded request carries at most 4.

Read `error.details.unsupported`, which names the offending feature when the field is present; don't assume it always is. If you recognize the value, remove that feature and keep the thread, or keep the feature and send the request without `thread`. For any value your code doesn't recognize, the default branch is to send without `thread`, which means sending the full conversation as an ordinary request.